As the Enterprise administrator at a logistics company, Grace wants every developer to sign in to Claude Code the same way. She had enforced a sign-in method, but it only held in the terminal, so she sent reminders to people who logged in through their editor or from SDK code.

The `forceLoginMethod` setting for Enterprise covers those routes from Claude Code 2.1.212, released on July 17, 2026. That release changed it to be enforced for VS Code extension, SDK, `setup-token`, and `install-github-app` logins, not just the terminal. With her developers on 2.1.212 or later, the method Grace enforces applies to all four additional login paths. She should warn anyone who had used another method on one of those paths that the enforced method now applies there too.